**Fields of a session item in List Sessions (Amazon Bedrock)**

`BetaManagedAgentsBedrockSessionListItem` is the type of each entry in the `data` array returned by List Sessions, the beta Claude Managed Agents endpoint on Amazon Bedrock. It has twelve fields: `id`, `agent`, `archived_at`, `created_at`, `created_by_me`, `resource_arn`, `resources`, `status`, `title`, `type`, `updated_at` and `usage`. The `type` field always holds `"session"`. Four of them can be null: `archived_at`, `resource_arn`, `title` and `usage`. `created_by_me` is a boolean that is true when the caller making the list request created that session.